While reviewing a teammate's setup script, an operations lead notices that it launches example servers by package name alone, with no version number. His first fix is to add whatever number he remembers and never touch it again.

For Model Context Protocol (MCP) reference servers run with `npx`, `uvx` or `pip`, an exact version should always be specified:

```bash
npx -y @modelcontextprotocol/server-memory@2.2.2
uvx mcp-server-git@2026.11.27
pip install mcp-server-git==2026.11.27
```

The number should come from the package's npm page (for the TypeScript-based servers) or PyPI page (for the Python-based ones), which shows the current version. Pinning is not a one-time task, because the pin needs updating whenever a security fix is released. It also has a limit: it fixes the package's own version but does not cover that package's dependencies.